When a conversation with Claude runs long, the Claude Cookbook offers two compaction recipes, and the goal decides which one fits. To keep a long-running agentic workflow within context limits by compressing its history automatically, the match is the November 2025 recipe "Automatic context compaction." For compaction that is instant, built on background threading and prompt caching, the match is the January 2026 recipe "Session memory compaction."